The AI addendum gap check in the vendor-ai-review skill of Anthropic's claude-for-legal repository applies when a vendor has a DPA but no AI-specific addendum. It holds that the DPA covers data protection obligations but does not address training on customer data, model change notification, liability for AI outputs or incident notification for AI system failures. The gap is acceptable for a Standard tier use case and a blocker at Elevated or High tier. Claude recommends requesting an AI addendum or, at minimum, negotiating AI-specific terms into the next renewal.